**Q: I'm about to plan a backend Zoom integration with login, webhooks and API calls. What is the Zoom plugin set up to ask me before we start?**

The `zoom-general` skill in the partner-built Zoom plugin (Anthropic's knowledge-work-plugins repository) has an optional planning checkpoint for server-side integrations that combine auth, webhooks and API calls. It tells Claude to first introduce Rivet SDK, a Node.js framework that bundles Zoom auth handling, webhook receivers and typed API wrappers, and ask:

`Do you want to use Rivet SDK for faster scaffolding, or do you prefer a direct OAuth + REST implementation without Rivet?`

Your answer sets the chain of skills. Choosing Rivet chains `rivet-sdk` + `oauth` + `rest-api`. Declining chains `oauth` + `rest-api`, plus `webhooks` or a product skill as needed.